`platform = "bedrock"` makes the Anthropic Terraform provider manage Claude Managed Agents on Amazon Bedrock. This mode requires both `aws_region` and `aws_account_id`. The only types available in it are `anthropic_beta_bedrock_agent`, `anthropic_beta_bedrock_memory_store`, `anthropic_beta_bedrock_memory`, and their data sources. Those types, in turn, aren't available on any other platform.

```terraform
provider "anthropic" {
  platform       = "bedrock"
  aws_region     = "us-east-1"
  aws_account_id = "123456789012"
  workspace_id   = "proj_example"
}
```